**Who on a team ought to own an agent, and how does it get better over time?**

Anthropic's article on Asana's human-agent teams, published September 29, 2026, recommends finding subject matter experts inside the business to help build the agents a team uses. Others can give feedback on tasks but cannot rewrite the agent. Ownership should follow expertise: the team responsible for the standard an agent applies, such as brand voice or planning conventions, owns or administers that agent. For improvement, the article says feedback can make the agent better with time and advises building its memory as the work happens. Ask the agent to remember decisions worth keeping, and to delete those that are no longer relevant or true.